Putting the vault credentials of a self-hosted Claude Managed Agents server in a secret manager takes two decisions that apply to every store. One is which manager holds them, chosen from `hashicorp_vault`, `azure_key_vault`, `gcp_secret_manager` and `aws_secrets_manager`. That choice goes in `secret_store.type` (`CMA_SECRET_STORE__TYPE`), and with no choice the credentials remain in the database. The other is how the names of server-created secrets begin, which is `secret_store.prefix` (`CMA_SECRET_STORE__PREFIX`), a mandatory setting as soon as a type is present.